**My `~/.bashrc` exports my Anthropic token. Won't commands from the orchestration mode example pick it up from there?**

The example anticipates that case. Its Python `run_bash` function, which executes model-requested shell commands, builds the command line from these pieces:

```python
without_keys = ["env", "-u", "ANTHROPIC_API_KEY", "-u", "ANTHROPIC_AUTH_TOKEN"]
```

```python
[*without_keys, "bash", "--norc", "-c", command]
```

`env -u` unsets both credential variables, and `--norc` skips `~/.bashrc`, which could otherwise export them again. Don't read this as containment. The command still runs with no sandbox and with the permissions of the launching process, and the function's docstring says "No sandbox: example code only."